Greenfield projects and well-defined tasks with clear success criteria are two kinds of work recommended for a repeated-prompt loop in Claude Code. The other two on the same list are tasks that require iteration and refinement, and iterative development with self-correction. All four appear under "Good for" in the help command of the Ralph Loop plugin, which implements the Ralph Wiggum technique.